Reaching the right attorney at Anthropic can start with a "legal challenge coin" tapped against a vintage payphone. The phone rings, and an AI bot picks up, works out what the person needs and sends them to the appropriate lawyer. The device, described by Anthropic in December 2025, was built by a lawyer who does not know how to code: Mark Pike of the legal team. Pike said that he partners with Claude on projects involving code without being the one coding, and called himself "just very good at troubleshooting."